**Q: I've got half-finished work staged. Am I right that the Claude Security plugin for Claude Code leaves my checkout alone while it works on fixes?**

You are. Each fix is developed away from your working tree, in a scratch copy of the repository, and your own checkout and index (git's staging area) are never touched. After a fix is written, agents independent of the one that wrote it review the change. That review includes a look at your project's tests against the change, plus a fresh look at the diff on its own terms for anything new it might introduce.